A market researcher knows from years of practice where to look first and what to check it against. She wants her AI assistant, which can already reach her team's files and customer records, to search in the same order.

In Anthropic's terms, this is discovery, and a skill directs it. MCP (Model Context Protocol) connects Claude to the sources, and a skill tells Claude which ones matter for a task. Anthropic's December 2025 article on skills and MCP servers gives two illustrations. A research skill might say to start with the shared drive, cross-reference against the CRM, then fill gaps with web search. A meeting prep skill might specify checking the project page first, then previous meeting notes, then stakeholder profiles. The researcher can write her own search order into a skill in the same way.